**Worked example: a developer's session on Claude Code 2.1.354**

A developer updates Claude Code to version 2.1.354 and resumes an earlier conversation. Four changes from that release come up during the work.

She begins by @-mentioning a file that is a symlink leading outside the project, and it is left out. Version 2.1.354 changed @-mentions to skip some symlinks of that kind. To attach the file, she adds a `Read` allow rule for the file that the link leads to. Her teammate on Windows meets a related change: project agents, commands and `.mcp.json` files that link to a network share load once he trusts the folder.

Next, Claude starts a sign-in to an MCP (Model Context Protocol) server. She finishes it from her browser, and Claude Code asks nothing further. Version 2.1.353 had added a second question in Claude Code, and 2.1.354 returned to finishing from the browser without it.

Later she runs `/rewind` and picks a prompt from before the resume. Her current permission mode stays as it is, which would also be true for a prompt from before a `/branch`. Had she picked a plan mode prompt, plan mode would still have turned on.

Finally she works in VS Code with the new look and expects to spend time in another window. She turns on this setting:

```
claudeCode.systemNotifications
```

The optional system notifications tell her when Claude needs her. Her environment has `DISABLE_PROMPT_CACHING_OPUS` turning prompt caching off, so VS Code also shows a dismissible warning, as it would for `DISABLE_PROMPT_CACHING`.